**Someone said every model in Claude Code gets the lean system prompt by default. Is it really all of them?**

Not all of them. Claude Code 2.1.154, released May 28, 2026, made the lean system prompt the default for all models with a list of exceptions: Haiku, Sonnet, and Opus 4.7 and earlier. Opus 4.8, which arrived in that same release, fell outside those exceptions, so it got the lean system prompt as its default. A session on a Haiku model, a Sonnet model, Opus 4.7, or an older Opus version was left out of the change. Which default applied in 2.1.154 therefore depended on the model the session was using.